**Context rot on a 1M-token window**

Context rot is the decline in a model's ability to recall information accurately as the number of tokens in its context window grows. The Claude Cookbook (March 20, 2026) described it as the failure mode of a long-running agent that has a 1M-token window and no context management. Such an agent keeps running and its requests are not rejected. As the window fills, though, a document read early remains technically present while buried under everything read since. Recall of its details degrades, and the quality of the final synthesis depends on that weakened recall.